**Memo: preparing a Claude Code security pilot**

To: Platform and security teams
Re: Permission policy and settings delivery

Anthropic's "The enterprise guide to securing coding agents," published November 23, 2026, closes by saying that its controls work as layers, each covering what the others miss. It advises piloting on one repository to see how those layers hold up in your environment before you widen the rollout. Two topics from the guide bear on how a pilot is set up.

The first is how much Claude Code can do without asking. In the baseline configuration, admins provide managed deny and ask rules, and developers remain free to add allow rules. In the locked configuration, the admin's rules and hooks are the only ones that apply and bypass mode is switched off. Hooks are scripts, HTTP endpoints or MCP tools that Claude Code runs automatically at fixed points in a session. The locked configuration uses these settings:

- `allowManagedPermissionRulesOnly`
- `allowManagedHooksOnly`
- `permissions.disableBypassPermissionsMode`

The second is whether the policy you wrote is the one in force. Claude Code ranks managed settings sources with server-managed settings first, followed by MDM or OS policy, managed settings files and the HKCU registry. By default it applies only the highest-ranked source that has a policy key and ignores the others with no warning, except for a few keys that are read from every admin source. The guide's example is an MDM profile that enables the sandbox while a managed settings file holds the egress allowlist: the allowlist never applies. To combine the admin sources, set `managedSourcesBehavior` to "merge".